A nurse considering a move into teaching asks Claude how long retraining might take, what it could cost and whether she should do it. She has said little about her savings or family. Two cases in Anthropic's discernment-nudge skill, from the anthropics/skills repository, apply here. The skill tells Claude to offer a nudge, meaning 2-3 short follow-up questions after the answer, when it has given estimates, projections or numbers (costs, timelines, rates, probabilities) that are plausible but not grounded in the user's specific situation. It says the same for advice or a recommendation in a consequential domain: business strategy, health, legal, financial, career or interpersonal. The condition there is that the right answer depends heavily on context Claude doesn't have. Her cost figures fall under the first case and the career recommendation under the second, provided no nudge came earlier in the conversation.